Follow-up messages to a helper agent are possible in Claude Managed Agents (beta) as long as the helper's thread still exists, and it stays available until the developer archives it. The helper works in a separate session thread that the developer can list and stream, while the agent that handed out the task determines what happens next. Helpers that operate this way in multiagent orchestration are called subagents.